A housing clinic professor has twelve individual case memos on her screen in the last week of term, and she wants one document that shows the whole changeover at a glance instead of opening each file. The `/semester-handoff` skill in the legal-clinic plugin of Anthropic's claude-for-legal repository writes exactly that document, which it calls the cohort summary. The order matters: the skill first produces a handoff memo for every active case, and only after all of those are done does it write the summary. The file is saved in the same semester folder as the per-case memos:

```
~/.claude/plugins/config/claude-for-legal/legal-clinic/handoffs/[semester]/_summary.md
```

Here `[semester]` stands for the term that is ending. She opens `_summary.md` to see the cohort as a whole and turns to the individual memos for case detail.